`enable_outbound_web_identity_federation()` is a method on the boto3 IAM client in Python. It turns on AWS outbound web identity federation, the account-level flag (off by default) that Workload Identity Federation (WIF) to the Claude API needs when tokens come from the STS `GetWebIdentityToken` API. It can be run as a single shell command:

```bash
python3 -c "import boto3; boto3.client('iam').enable_outbound_web_identity_federation()"
```